How often should an agent on the Claude API drop its stale tool results? Rarely, and in bulk. Each clear costs a cache write, meaning that content is written to the prompt cache again. Clearing a little at frequent intervals multiplies that charge, while a few large batches keep the number of writes low. This guidance applies whenever you use context editing, the feature that performs these clears.